**The `web_search` slug**

`web_search` is a slug in `disabled_features`, the configuration key that turns off features of the Claude for M365 add-ins. Listing it removes the built-in web search tool and the built-in web fetch tool, whose queries are served by Anthropic's search provider. It also removes the web search toggle that users see in the add-in. Code execution is unaffected by this slug.